Consider two operators who each move a self-hosted Claude Managed Agents server to new storage for the preview Files API, keeping the old storage in place. The first server goes on reading its older files, and the second answers with a `500` error for them. The type of the earlier store explains the difference. The first operator left a bucket that the server still has access to. The second left a directory, whose files fail until that operator changes the store back.